**Where the user's Entra ID token arrives in a direct provider deployment**

When Office agents authenticate against Amazon Bedrock, Google Vertex AI, or a gateway, the traces in a custom OpenTelemetry collector have no Claude.ai user attributes, so identity must come from another record. A user's Entra ID token is delivered as a Bearer header to your bootstrap endpoint. An administrator who has isolated an add-in session with `session.id` can attribute it to a person by correlating it with that bootstrap endpoint's request log.